**Is there anything in Anthropic's plugin repos that walks through getting a Zoom Team Chat app set up from scratch?**

Yes. Anthropic's `knowledge-work-plugins` repository on GitHub contains a Zoom plugin under `partner-built/zoom-plugin`, a Claude plugin for planning, building and debugging Zoom integrations. Among its skills is one called `team-chat`, and that skill includes an Environment Setup guide at `partner-built/zoom-plugin/skills/team-chat/concepts/environment-setup.md`. The guide covers three things: configuring a Zoom Team Chat development environment, obtaining credentials, and setting up the app itself. It begins with account prerequisites, then moves through creating the app in the Zoom App Marketplace, filling in basic information, enabling Team Chat for chatbots, and collecting credentials such as the Client ID and Bot JID.